**Inventories and conversion tooling at the Planned level in Anthropic's code modernization playbook: how far do they go?**

Both exist, and both are limited. At the Planned level of the example maturity model in Anthropic's code modernization playbook, organizations keep basic inventories of their legacy systems that record lines of code, age and criticality. Those inventories come without sophisticated return-on-investment (ROI) analysis. On the tooling side, some automated conversion tools help with the work, but the playbook notes that humans still verify most of the code translations manually. Planned is the second of the model's four levels, above Ad hoc and below Systematic.